**Resolution range and the 1080p finding for Claude Sonnet 5 computer use**

Computer use on Claude Sonnet 5 is not tied to one image size. It works across resolutions, with an upper limit of 2576px / 3.75MP (megapixels). Within that range, Anthropic's internal computer use testing shows that images sent at 1080p provide a good balance between performance and cost.